Both Fable versions (5.1 and 5.2), both Opus versions (5.5 and 5.6), both Sonnet versions (5.5 and 5.6), and Claude Haiku 5.5 add up to a seven-model set for preserved thinking, the feature that rules on which past reasoning Claude can build on. An application calling the Messages API and one built on Managed Agents see that same set, which includes no Claude Mythos model. This is the coverage offered by Claude Platform on AWS.